Yuki's helpdesk product shows "Something went wrong" for every failed Claude call, and customers who pay Anthropic through it can't tell whether they need to do anything.

Linked billing (beta) distinguishes the cases. When a linked customer can't be billed, Anthropic refuses the request and doesn't bill the platform for it. The status code gives the reason:

- **402:** the customer has reached its spend limit or Anthropic can't currently bill it, for example because it's out of credits or suspended. The customer has to act, so Yuki asks them to check limits and billing in the Claude Console.
- **403:** Anthropic can't bill the customer for any other reason.
- **503:** Anthropic may return this when it can't confirm right now whether the customer can be billed. Yuki retries with backoff and shows the customer no error.